A team benchmarks its code-review agent every week and needs each result to come from exactly the model the agent names. A refusal is acceptable in the scores, but a reply from a substitute model would distort them.

On self-hosted Claude Managed Agents with the `anthropic` inference provider (the Claude API), the server requests server-side fallback by default, except for agents that pin a region. Fallback lets another Claude model, chosen by Anthropic, answer a request that a safety classifier declines.

To allow only the models that the agents name, the team sets `inference.model_fallback` to `false` and applies the change. From then on, a declined request ends the turn with a refusal, which is what happens with every other provider.

One cleanup step applies later: only `anthropic` accepts `inference.model_fallback`, so the setting must be removed before switching to `bedrock`, `vertex`, `foundry` or `gateway`.